**Q: I asked for usage up to 14:45, but the row came back with `ending_at` at 14:00. Is that a bug?**

No, that is how an unbucketed report works. On the Claude API's beta endpoint `GET /v1/organizations/analytics/usage`, a report without `time_bucket_width` covers whole hours, so each row's `ending_at` is your requested `ending_at` rounded down to the hour. If you omit `ending_at`, the endpoint takes the earlier of now and `starting_at` plus 31 days, then rounds that down to the hour.

With `time_bucket_width` set (`1d`, `1h` or `1m`), a row's `ending_at` is the end of that row's time bucket instead. In both cases the value is an RFC 3339 UTC timestamp and is exclusive: it marks the end of the period and is not itself included.